Tool versions and organization settings both limit what a "supported" report means for Claude's web search and code execution tools. A model counts as supporting one of them if it accepts some version, which may not be the version a given request names. An administrator can also disable web search, and requests using it then fail. The reports in question are `server_tools.web_search.supported` and `server_tools.code_execution.supported`, part of the Models API `server_tools` capability.